**Finding the concurrency option in your SDK**

How many tool calls run simultaneously is a natural question when a Claude Managed Agents (beta) agent continues working with calls open, as it does with async tools. For clients built on the session tool runner or on `EnvironmentWorker`, first make sure that the latest version is installed, because that update has to come before async tools are used. Then look for the option called `MaxConcurrentCalls` in Go, `maxConcurrentCalls` in TypeScript, and otherwise `max_concurrent_calls`.